Jonas maintains a research assistant whose sessions run long. Outputs from lookups made much earlier pile up in the conversation, and he would rather not write the trimming logic himself.

Context editing on the Claude developer platform drops old tool results server-side once a conversation gets long. According to the Building blocks README in Anthropic's `anthropics/cwc-workshops` repository, it is in beta, identified as `context-management-2025-06-27`.

The workshop's sixth program turns it on in the same request as the memory tool:

```bash
python 06_memory.py
```

Jonas should keep the two features distinct. Context editing happens on the server and removes old tool results. The memory tool is generally available and client-side: Claude asks to `view` and `create` files under `/memories`, and the developer's code decides where they land. One request can carry both, as `06_memory.py` shows.